A status of "retired" or "deprecated" for a Claude model is tied to a set of platforms. Claude Models on Google Cloud (Google managed) follows a retirement schedule of its own, and so does Amazon Bedrock. On the Claude API and the other platforms that Anthropic operates, the deprecated label applies to Claude Opus 4.5, and the model already retired is Claude Opus 4.1.